**Telling a live attestation from a lapsed one**

The presence of an attestation on a security control in the Claude Compliance API's security posture response does not show that it still applies, since lapsed ones keep being returned. An attestation is out of effect when its review (end) date has come (`review_due`) or when the automatic check passes (`check_passing`). It is also out of effect when that check fails on a value other than the one whose risk was accepted, or fails after the accepted risk was recorded as ended (`setting_changed`). Unknown values count as not in effect, and null is never sent. The test is whether `state` equals `in_force`.